A community-management bot reads Slack channels and writes replies. Slack handed its developer a refresh token alongside the access token, and she wants both stored together with the app's client details. Claude Managed Agents (beta) keeps MCP server credentials in vaults, and an OAuth credential there accepts refresh settings when it is created.

In the Anthropic Java SDK, she builds them like this:

```java
var refresh = BetaManagedAgentsMcpOAuthRefreshParams.builder()
    .tokenEndpoint("https://slack.com/api/oauth.v2.access")
    .clientId("1234567890.0987654321")
    .scope("channels:read chat:write")
    .refreshToken("xoxe-1-...")
    .clientSecretPostTokenEndpointAuth("abc123...")
    .build();
```

The result goes to `.refresh(refresh)` on `BetaManagedAgentsMcpOAuthCreateParams.builder()`. Her two scopes, one for reading channels and one for posting, share a single space-separated string. The client secret is the value passed to `clientSecretPostTokenEndpointAuth`.